To have Claude change code in a GitHub repository without setting up anything locally, let the work happen on a remote machine. Claude copies the repository you pick into an isolated virtual machine, edits the code, and leaves you a pushed branch to review. The virtual machine is part of cloud infrastructure that is Anthropic-managed unless configured otherwise. In Claude Code, this way of working is called a cloud session. It needs a Pro, Max, Ultra, or Team plan, or an Enterprise seat that includes Claude Code.